To watch what a Claude Managed Agents session does as it happens, a Go program subscribes to that session's events over SSE (server-sent events). Two lines with the Anthropic Go SDK's beta session API set this up. The first passes the session's ID to `StreamEvents`, and the second schedules the stream to close when the surrounding function returns.

```go
// session is an existing Managed Agents session
stream := client.Beta.Sessions.Events.StreamEvents(ctx, session.ID, anthropic.BetaSessionEventStreamParams{})
defer stream.Close()
```